429 Too Many Requests is the Claude Enterprise Spend Limits API's response to traffic above its rate limit. That limit is 60 requests per minute for the organization. It is not counted endpoint by endpoint: the four spend limit endpoints and the four increase request endpoints, eight in all, draw on one shared allowance. Reading effective limits, setting overrides and approving or denying requests all count toward the same 60.